**We're nervous about moving all our Claude Code self-hosted runners under the egress rule. How do we try it safely first?**

The egress rule limits what runners can reach once they use the self-hosted Agent Proxy (public beta). To test before switching, use a separate test environment that has its own key and its own proxy. If your proxy was already running, update every copy of it, and then update the Claude Code that your runners start with.

Next, unless existing runners need to register directly, test a single runner. Apply the rule through a tag, account or pod selector that belongs to that runner alone, before it starts. Give it the proxy's address and hosts entry, then check that it passes the `/healthz` check.